Write the code that resends a full conversation on day one, and keep all messages in your own application as the authoritative record. The reason is a delay in feedback: after the Claude Messages API answers a turn that it was asked to hold server-side, nothing in that answer reports whether the turn was saved. Only the following continue request reveals the outcome. This applies to both create and continue requests on message threads, a beta feature using the `message-threads-2026-08-12` header.